`state` is a read-only String attribute of the `anthropic_beta_organization_webhook` resource in the Anthropic Terraform provider. It says whether deliveries are sent to the webhook endpoint, and its available values are "disabled" and "enabled". Terraform does not change `state`. Disabling an endpoint is done with the API, and so is enabling it again after the API has disabled it.